Not every factor that orders Claude Tag's allow and block rules is visible in API responses. Agent Proxy normally works from the Slack channel's Bundles outward in an Anthropic-hosted environment, stopping at the first level with a match, yet a domain entry may hold a priority of its own that shifts its position. The Claude Tag API, a beta for Claude Enterprise organizations only, neither shows nor sets this priority. Entries that can carry one are read-only entries, returned with `read_only` set to `true`.